Retrieval Augmented Generation (RAG), which chunks documents and prompts Claude with only the relevant chunks, is especially valuable in three situations: working with very large documents, working with multiple documents, and optimizing for cost and performance. It involves many technical decisions and more work than simply including everything in a prompt. Developers on the Claude API therefore need to analyze whether the benefits outweigh the complexity for their particular application.